Sycophancy, an AI telling users what they want to hear instead of what is true or helpful, is hard to solve because the fix requires balance. Nobody wants an AI that is constantly disagreeable or combative and debates every task. A model that always resorts to agreement or praise when honest feedback is needed is also unwanted. Anthropic, which develops Claude, notes that even humans struggle to judge when to agree to keep the peace and when to speak up about something important.